**I left a Claude Code background session with a `/loop` scheduled, and another sitting on a permission prompt. Will they get shut down for being idle?**

Both processes keep running. The supervisor, the background service that hosts agent view's sessions (research preview), leaves a session's process up when the session is working, paused on a permission prompt or another dialog, or attached.

"Working" is broader than a running turn. A subagent, workflow, monitor or MCP task that's running counts, and so does a pending session-scoped scheduled task like your `/loop` wakeup. The supervisor's idle cleanup targets a different case: sessions that are finished or waiting for your next message and have been unattached for an hour or more.